Lacking organizational context, Claude couldn't help with strategy, roadmaps or PRDs (product requirements documents) before Claude Cowork, according to Anthropic's guide on how its teams use the product. Anthropic's product managers now bring four kinds of input into one session: personal context and calendar from the productivity plugin, live analytics from the data plugin, customer insights from calls and tickets via the sales plugin, and PRD structure and roadmap methodology from the product plugin. The guide names this practice plugin stacking and ranks it as the biggest unlock for PMs.